Adding one value through a request option in the Anthropic TypeScript SDK can remove others, because two of the options overwrite and don't merge. A query parameter that the method would normally send is lost unless you list it again in your `query` object. A `client.messages.create()` call goes out without `model` and `messages` once a replacement body is supplied through `body`. Adding a header is done with a separate option, `headers`:

```typescript
const message = await client.messages.create(
  {
    max_tokens: 1024,
    messages: [{ role: "user", content: "Hello, Claude" }],
    model: "claude-opus-5-6"
  },
  { headers: { "X-My-Header": "value" } }
);
```